Over six months, a graduate student building analysis software for his thesis has accumulated a to-do file, two planning files and a half-finished list of decisions, all in markdown. Each new session with his AI assistant begins with working out which of them is current.

The Claude marketplace plugin Saga — Project Tracker for AI Agents replaces that arrangement with a structured SQLite database. The assistant uses the database to track projects, epics (larger groupings of tasks), tasks, subtasks, notes and decisions, and the records carry across sessions. The plugin's listing puts the contrast in a few words: "No more scattered markdown files". For the student, a to-do item becomes a task, a smaller step becomes a subtask, and a choice of method becomes a recorded decision. All of it sits in one database that the assistant can consult when the next session starts.